**Troubleshooting: gcloud is signed in, but Claude Code setup on Google Cloud isn't finished**

*Applies to:* Claude Code with Claude Models on Google Cloud (Google managed), where Google operates Claude within Agent Platform (formerly Vertex AI).

*Situation:* You ran `gcloud auth login`, yet you haven't reached the finish line, which is Claude Code answering you and `/status` showing your project ID.

Setup has three parts: the project is readied once, each person gives their account access, and each person points the app at the project. Check them in that order.

**1. Has the project been prepared?** Calls to Claude require the Agent Platform API to be turned on and a Claude model to be enabled in the project. An admin usually handles this, once per Google Cloud project. Ask whether it has been done for yours.

**2. Does your account have permission?** A ready project doesn't give you access automatically. The identity making the calls needs an Identity and Access Management (IAM) role containing the `aiplatform.endpoints.predict` permission. Agent Platform User (`roles/aiplatform.user`) is one such role.

**3. Did you complete the right sign-in?** The commands `gcloud auth login` and `gcloud init` sign in the gcloud CLI itself. Claude Code calls Claude with Application Default Credentials, a separate set of Google Cloud credentials that each person creates with this command:

```bash
gcloud auth application-default login
```

**4. Is Claude Code pointed at the project?** Once the first three checks pass, connect Claude Code to the project, send it a message, and run `/status` to compare the project ID with the one you intended.